Anyone who wants to read the instructions that Claude Fable 5.1 runs with on claude.ai and the Claude apps can do so, because Anthropic makes that system prompt public. It is filed among the Claude Platform release notes, under a `system-prompts` path that ends in the model's ID. The full address is https://platform.claude.com/docs/en/release-notes/system-prompts/claude-fable-5-1.